Claude in Amazon Bedrock accepts three authentication paths on its `bedrock-mantle` endpoint, and your security requirements decide among them. The Bedrock service role, with AWS-managed keys, is the recommended one and gives the most secure, long-lived access. IAM assumed roles provide identity-federated access, with sessions that last 12 hours at most. Bearer tokens, which AWS calls Amazon Bedrock API keys, are the least preferred path and are meant for software that can't sign requests.